The SDK accumulator helper handles reconciliation of Claude Managed Agents live previews, and it ships in the Python, TypeScript and Go SDKs. It implements the accumulate-and-reconcile pattern: text fragments from `event_delta` events are gathered under `(event_id, index)`, discarded when the buffered `agent.message` with the matching `id` arrives, and closed on `span.model_request_end` if still unreconciled. Developers working with any other SDK apply the same pattern manually to that SDK's generated event types.